**Q: We rolled out a policy turning off Claude Code telemetry, and our engineering managers rely on the organization's analytics dashboard. Are those two connected?**

They are. Once `DISABLE_TELEMETRY` is set through managed settings (the policy your organization deploys to developers), Claude Code no longer sends the usage data that your organization's analytics dashboard is fed by. The effect covers the developers the policy reaches, so the dashboard stops receiving usage data from those people. A typical policy that causes this is:

```json
{
  "env": {
    "DISABLE_TELEMETRY": "1"
  }
}
```

Talk to whoever reads the dashboard before widening the rollout, because each developer you bring under this policy is another one whose Claude Code usage data stops arriving.